**`anthropic-beta: managed-agents-2026-04-01` on vault updates**

`managed-agents-2026-04-01` is the beta name that Anthropic's example requests send to the Claude API's Update a Vault endpoint, `POST /v1/vaults/{vault_id}`. It is passed in the `anthropic-beta` header and paired with `anthropic-version: 2026-10-21`. The endpoint updates a vault, the Managed Agents object that stores credentials for agents during sessions. In curl, the two headers appear as:

```bash
-H 'anthropic-version: 2026-10-21' \
-H 'anthropic-beta: managed-agents-2026-04-01' \
```